# How to Handle an Anthropic Tax Qualified Invoice at a Company in Japan

These steps are for finance staff at a Japanese company that pays for Anthropic services and sees Japanese consumption tax (JCT) on its invoices. Anthropic charges JCT at 10% starting April 1, 2026.

1. **Confirm that the company is eligible for a credit.** Input tax credits, which are credits for consumption tax paid on purchases, are available to corporate customers who are subject to consumption tax. Those customers receive the credits by using the qualified invoices that Anthropic issues.

2. **Verify the issuer.** Anthropic's Qualified Billing Business Registration Number is T7700150134388. Look the number up on the National Tax Agency's "Qualified Invoice Issuer Publication Site" to check it.

3. **Find the tax amount in yen.** The Tax Qualified Invoice (TQI) shows the JCT amount in Japanese Yen (JPY). The currency in which Anthropic bills the company stays the same as it was before the tax was introduced. If that billing currency is not yen, the TQI is where the yen figure for the tax appears.

4. **Take credit questions to the tax representative.** For the details of receiving input tax credits, the company's tax representative is the person to ask.

5. **Route treatment questions internally.** An inquiry about consumption tax treatment goes to the company's own tax officer or accountant.